**Q: What controls how much goes into the spans the Claude API exports to my OpenTelemetry destination? Which options exist?**

That is the destination's content mode, the type `TelemetryDestinationContentMode`. It determines what the spans that the Claude API exports to a telemetry destination contain, and it takes one of two values:

```
TelemetryDestinationContentMode = "metadata_only" or "content"
```

So a telemetry destination uses either `"metadata_only"` or `"content"`. Anthropic's OpenTelemetry export guide describes what the spans contain in each of the two modes, and it is the place to check before choosing one.